A product manager at a furniture retailer keeps asking the same question after each release: the developers changed the checkout, but has anyone confirmed that it still behaves as intended? While browsing the Claude marketplace on claude.com, he finds the mabl plugin and wants to know what kind of product mabl is.

The plugin's listing calls mabl "the test automation harness that closes the loop between application change and verified behavior." That wording is the listing's own description. It places mabl in the gap that worries him, between an edit to the application and confirmation of how the application then behaves.

The plugin itself is the MCP server for mabl, the connector that exposes mabl's functions as named tools. It is used to author, run, edit, and analyze end-to-end tests, and he can add it with the listing's "Add to Claude" button.